Tomás designs the interface of a desktop app for translators, a host application that calls Model Context Protocol (MCP) servers. When someone submits a whole book, he cannot decide what the screen should do, and a colleague suggests simply labeling the request "slow".

MCP proposal SEP-1686 (Tasks, created 2025-10-20) addressed this choice. It argued that a host needs to know a request's execution pattern to pick a UX: block, show a spinner, or let the user carry on working. An annotation alone can signal that a request might take a long time, but it offers no mechanism to check status or to retrieve results afterward. Tasks supply that mechanism, because a task ID lets the client query state and fetch the result later.

The proposal records the experimental `2025-11-25` feature, and subsequent protocol changes appear in the current specification and its changelog.